**Q: Our JWT library rejects Claude Tag's identity tokens because of the header type. Is the token malformed?**

Probably not. An OAuth 2.0 authorization server connected to Claude Tag must accept both `oauth-wag+jwt` and `JWT` as the identity token's `typ` header, and some libraries refuse `oauth-wag+jwt` unless you configure them to allow it.

Verification should still use a standard JWT or OIDC library, configured with the connection's four values:

* Issuer: `https://identity.anthropic.com/agents`, matched exactly.
* JWKS URL (the signing keys): `https://identity.anthropic.com/agents/jwks.json`, accepting ES256 only.
* Audience: copied from the **Audience** row in the **Connect an authorization server** dialog.
* Expiry: tokens expire 10 minutes after issue; check `exp` with up to 60 seconds of clock skew.